An anomaly alert that clears may not mean traffic came back: a long dip pulls the expected band downward, and the detector can report "recovered" simply because it adjusted. The band can also be pushed upward by a burst within the lookback period, so ordinary traffic then appears low. A reading under the band is therefore different from a reading close to zero, and comparing against the same hour on earlier days of the same weekday helps. These cautions come from the `incident-investigate` checklist in Anthropic's claude-tag-oncall plugin.